**What triggers "has sessions attached to it that this API cannot delete" when I delete a project through the Compliance API?**

You see this 409 (type `invalid_request_error`) when `DELETE /v1/compliance/apps/projects/{project_id}` targets a project in the new projects experience. Any one of three conditions is enough:

* The project contains a session that this endpoint is unable to delete, for example a thread connected to the owner's computer, or a thread session owned or started by another user.
* One of its chats is connected to the owner's computer.
* It has more than 5,000 sessions.

This differs from the 409 for classic projects (`is_coordinated` is `false`), whose message says the project has chats attached and tells you to delete or detach them.